Every morning, a regional newspaper's data desk has an agent assemble an election-results spreadsheet. The developer has written a loop around it: read the file, decide whether it looks finished, and send "try again" when it doesn't. That loop is now longer than the code that starts the job.

Claude Managed Agents, which is in beta, replaces this loop with an outcome. An outcome states two things to a session: what the finished result should look like, and how its quality is to be measured. The agent aims at that target, evaluates its own work and keeps iterating until the outcome is met or it runs out of iterations. The developer sets one by sending the session a `user.define_outcome` event with a `description` of the spreadsheet and a `rubric`, a required markdown document of criteria.